Up to 2 hours can pass before a change to a workspace's Anthropic Human Review setting takes effect on Claude Platform. That setting controls whether Anthropic's approved reviewers can examine what automated safety monitoring finds, and an Organization Admin is the one who configures it. An organization that wants its new workspaces held to the same settings can set a workspace policy. Both tasks, the per-workspace change and the policy, are done on the Data retention page (platform.claude.com/data-controls/retention).